The self-hosted Agent Proxy for Claude Code (public beta) refuses certain known GitHub REST requests, such as deleting a repository, but it sends a saved credential with other requests to github.com. Those include changes to settings, branch protection, and webhooks. Give the GitHub token the fewest permissions it needs. For any further policy on which requests are allowed, use a request hook at the proxy.